Wei is porting a chatbot to Rust for a translation agency. He has added the protocol library to his project, but the compiler keeps rejecting his `use` lines because he is guessing which module holds each type.

The library is `rmcp`, the Rust SDK for the Model Context Protocol (MCP). The Rust version of the tutorial "Build an MCP client" (docs version 2026-07-28), written against `rmcp` 3.4, draws on three modules:

```rust
use rmcp::model::{
    CallToolRequestParams, CallToolResult, ClientCapabilities, ClientConfig, Implementation,
    ProtocolVersion, Tool as McpTool,
};
use rmcp::service::{ClientLifecycleMode, ClientServiceExt, RoleClient, RunningService};
use rmcp::transport::TokioChildProcess;
```

Seven names come from `rmcp::model`, with `Tool` renamed to `McpTool`. Four come from `rmcp::service`, and `TokioChildProcess` comes from `rmcp::transport`. The tutorial's `Cargo.toml` enables the `rmcp` features `client`, `transport-io` and `transport-child-process` with `default-features = false`.